**The universal five-step pattern of the Zoom Video SDK for Web**

The universal five-step pattern is the sequence that, according to the video-sdk skill of the partner-built Zoom plugin in Anthropic's knowledge-work-plugins repository, every Zoom Video SDK for Web feature follows. An app creates a client, initializes the SDK, joins a session, gets the media stream, and then uses features while listening for events. The fourth step carries a condition: the stream is fetched only after the join.

```
1. client = ZoomVideo.createClient()
2. await client.init(language, dependentAssets, options)
3. await client.join(topic, signature, userName, password)
4. stream = client.getMediaStream()   // only after join
5. await stream.startVideo() + client.on('event', handler)
```